**Our router picks a different Claude model per task. Models that can't do fast mode will just ignore `speed: "fast"`, right?**

No, they generally won't ignore it. A Messages API request with `speed: "fast"` to a model that doesn't support fast mode returns an error, so your router should add the parameter only for supported models. When a supported model, such as Claude Opus 5.5 on the Claude API, runs the request at fast speed, the response shows `usage.speed` as `"fast"`.

Claude Opus 4.6 is a special case. It has no fast mode, but with the `fast-mode-2026-02-01` beta header the request succeeds at standard speed and reports `"standard"`. On Claude Models on Google Cloud (Anthropic managed), that same request returns a `400` error.